During a long database refactor, Tomasz watches the status line for his background Claude Code task change several times a minute. He wonders whether each change is a model call, and whether the line can be trusted twenty minutes into a single turn.

He is looking at agent view (`claude agents`), the research-preview list of Claude Code background sessions, and its row text comes from two mechanisms. While a session is actively working, the text updates at most once every 15 seconds from the session's own recent output, and those updates send no model request. The summary itself comes from a Haiku-class model, which writes a fresh one when each turn ends. On a long turn like his refactor, that model also rewrites the summary every few minutes, so a busy row doesn't keep showing an outdated line.